Release week at a consumer app company fills one lawyer's inbox. Marketing wants sign-off on an ad headline, a product manager asks whether a feature is allowed, and nobody is sure which issues are serious enough to hold the ship date.

Anthropic describes the Product Legal plugin for Claude as "the connective tissue between a Product Review Doc and a launch." It reviews launches against the user's own framework and checks marketing claims for substantiation, which covers the headline. It triages "can we do this?" questions like the product manager's. It also learns what actually blocks a launch at the user's company, so its view of blockers reflects that particular business. The plugin can run in Claude Cowork and the Microsoft 365 add-ins for desktop use, where the lawyer reviews and approves its outputs before anything moves downstream.